**Does the shares endpoint have its own rate limit?**

*We loop over a few hundred Plugins and fetch shares for each. I figured this endpoint has a separate quota from our other Plugins API reads. Right?*

No, the quota is shared. List Plugin Shares (`GET /v1/organizations/plugins/{plugin_id}/shares`) is limited to 300 requests per minute, and all `GET` and validation requests in the Claude Plugins API draw on that same allowance.

The limit counts against the organization that the key was created in. For a key with no organization of its own, it counts against the parent organization. When you pace the loop for your Claude Enterprise organization, include the other Plugins API reads and validation calls made in the same minute. Setting `limit` to its maximum of `100` reduces the number of pages per Plugin.